**Organization settings > Organization and access as a plan check**

Organization settings > Organization and access shows the seat types of a Claude Enterprise organization, and those names reveal whether the plan is a legacy one. Seats labeled Chat and Chat + Claude Code mean the organization has the legacy seat types of a usage-based plan. Seats labeled "Standard" and "Premium" mean it is on the older seat-based plan, where a flat monthly fee per seat includes a usage allowance. Neither set is offered for new contracts.